`toolset_name` and `name` together identify a computer use call in a Claude API response. On a `tool_use` block from `computer_toolset_20260801`, the first field is `"computer"` and the second holds the member tool, meaning the specific action to run:

```json
{
  "type": "tool_use",
  "id": "toolu_017nJn3RgSCkTMwuZDb4uUov",
  "name": "screenshot",
  "toolset_name": "computer",
  "input": {}
}
```

One turn often contains several such blocks, an arrangement called a batch action.